# Two forks at adoption time: where the compaction block goes and what it carries

A Claude API client using on-demand compaction (beta `compact-2026-09-04`) adopts the returned `compaction` block on its next request: it removes from the front of the history exactly the messages it sent for summarizing and puts the block first. The remaining messages are the kept turns. Two things vary at this step.

## Fork 1: the block's position

| | Own `assistant` message | First content block of the first kept message |
|---|---|---|
| Accepted by the API | Yes | Yes |
| Kept turns checked by `prefix_diff.py` | Yes | No |

`prefix_diff.py` is the script that compares captured requests. It finds its alignment with the earlier request through a kept `thinking` block that both requests contain. Choose the separate message if you rely on that check.

## Fork 2: the `tool_changes` field

| | Block has `tool_changes` | Block lacks it |
|---|---|---|
| Origin | The compaction request also sent the `inline-tools-2026-09-15` beta header | No tool changes were recorded in the block |
| Net tool changes of the summarized messages | Carry over by themselves | Do not carry over |
| Your action | Return the block unmodified, send that header on every request that includes it, re-declare no tool change | Re-declare the tool changes |

## Where re-declarations go

Whatever you restate, whether system instructions or tool changes, belongs in one place: a `role: "system"` message on the adopting request, right after that request's new `user` turn, which itself follows the kept turns. Leave it there on later requests. Putting a system message between the block and the kept turns breaks their thinking.